Connectors in Claude Cowork link Cowork to a user's own systems so that it can work with them directly. They are set up by navigating to Customize → Connectors in Cowork. Databricks, Microsoft 365 and Snowflake are examples that are useful for answering data questions. The user keeps control of permissions and access for the tools that get connected.